Whether a self-hosted worker polls continuously or wakes on a `session.status_run_started` webhook, and whether it runs sessions in one process or in a sandbox per session, one compliance status stays fixed. It is set for Claude Managed Agents (beta) as a whole and reaches all of its sub-features, self-hosted workers among them. Under that status, Managed Agents is not eligible for HIPAA.